**Question:** We want the Claude Office add-in in Excel but not PowerPoint. Deleting the Presentation entry from the `<Hosts>` list at the top of the manifest should be enough, shouldn't it?

**Answer:** No, that covers only half of it. The manifest generated by the claude-for-msft-365-install plugin has two parallel host lists, and the `<Host>` element for `Presentation` (PowerPoint) must be removed from both. The top-level `<Hosts>` list identifies it with `Name="Presentation"`. The list under `<VersionOverrides>` identifies it with `xsi:type="Presentation"`, and that entry spans multiple lines, so delete the whole block:

```xml
<Host xsi:type="Presentation">...</Host>
```

Removing it from just one list leaves the manifest inconsistent. Make both edits directly in `manifest.xml`, then re-validate with `npx --yes office-addin-manifest validate manifest.xml`.